To protect against SSRF (server-side request forgery), the proxy in a Claude Platform MCP tunnel (research preview) by default connects only to RFC1918 private addresses: `10.0.0.0/8`, `172.16.0.0/12` and `192.168.0.0/16`. An upstream MCP server whose hostname resolves to anything else fails this check, which can happen on managed Kubernetes distributions that allocate the Service CIDR outside RFC1918. The proxy reports it with the log line `IP validation failed: <ip> is not a private address`.